Developers building an interactive chatbot for Zoom Team Chat need to understand how Zoom's webhooks work and how to implement a server that receives them. Material on that subject comes with the partner-built Zoom plugin for Claude, found in the anthropics/knowledge-work-plugins repository on GitHub. Inside the plugin's team-chat skill, the file `skills/team-chat/concepts/webhooks.md` holds it under the title "Webhook Architecture".